**Q: My agent asked to wake up after a certain delay, but I suspect a different delay was used. How would I check?**

The output of the `ScheduleWakeup` tool reports this directly. In the Claude TypeScript Agent SDK, `ScheduleWakeupOutput` has three required fields:

```typescript
type ScheduleWakeupOutput = {
  scheduledFor: number;
  clampedDelaySeconds: number;
  wasClamped: boolean;
  // optional fields omitted
};
```

`wasClamped` says whether the requested delay was clamped, so start there. `clampedDelaySeconds` is the delay that was actually used, and `scheduledFor` is the wakeup's scheduled time as an epoch millisecond timestamp. Mind the units: the delay is in seconds while the timestamp is in milliseconds, so `new Date(output.scheduledFor)` works on that output without conversion.